# Update or delete: two ways to replace a duplicate Bundle credential

Suppose the Claude Tag API (beta, Claude Enterprise organizations only) answers a credential request with `409` and `credential_already_exists`, and the request wasn't a resend. Another credential in the Bundle, the container that holds credentials alongside repositories and plugins, already has your `allowed_hosts` and `path_prefixes`. You want yours in its place.

Read the existing credential first, using the ID in `error.details.credential_id`. Both routes below do away with its secret, which may be a colleague's and which you can't bring back. Once you have decided, the credential's type picks the route.

| | Same type as yours | Different type |
|---|---|---|
| Operation | Update the existing credential | Delete it, then resend your request |
| What you send | Your secret, your settings, and `null` for each optional field that you don't use | The original request, again |
| Main risk | Overwriting someone else's secret | The deletion is permanent, and the resent request may still fail for another reason |

On the update route, the secret goes in `auth`, which the C# and Go SDKs spell `Auth`. Any update that lets a credential match more requests, or that alters another field of `auth`, must carry the secret. Leaving it out produces `400` with `credential_auth_required`, and the update has to be sent again with the secret included.

One loose end applies when the conflict arose while you were updating a different credential. The refusal left that credential with its old hosts and paths. After you update the existing same-type credential, you can delete the one that you originally tried to change.